# Decision guide: which Claude API webhook event matches what you want to track (beta)

The Claude API's beta webhooks name each event in `data.type`. Start from the situation you care about and match it to the type string and the field that identifies the resource.

**You need to know when an external key breaks.** Watch for `external_key.failed`, which signals that the key stopped working. Its counterpart, `external_key.recovered`, signals that the key is working again. Both name the key in `external_key_id`, a value of the form `ekey_...`, so a handler can pair a recovery with the earlier failure. The remaining fields are `organization_id` and `id`.

**You need to know whether an External Storage bucket passes Anthropic's check.** A bucket that failed the check produces `external_storage.failed`, and a bucket that passes the check once more produces `external_storage.recovered`. Match the two on `external_storage_id`, which has the form `estrg_...`. These events also include `organization_id` and `id`.

**You keep a list of memory stores.** Handle `memory_store.created`, `memory_store.archived` and `memory_store.deleted`. In all three, `memory_store_id` is the memory store that triggered the event, accompanied by `organization_id`, `workspace_id` and `id`.

**You want to group records by workspace.** That is possible for the memory store events, because they have `workspace_id`. External key and External Storage events lack that field, so group them by `organization_id`.

Whichever family you choose, prefer `external_key_id`, `external_storage_id` or `memory_store_id` over the `id` inside `data`, which is deprecated. The `id` at the top level of the `BetaWebhookEvent` is a separate value: the unique event identifier for idempotency.